**Pod identity as the basis for picking a customer**

Pod identity is one example of a sandbox's own identity, and in Linked billing such an identity tells your back end which customer an agent sandbox serves. Linked billing, a part of the Claude Platform OAuth Beta Service, gives every linked customer an OAuth access token that bills only that customer. Two rules govern how the back end hands those tokens out. The customer is determined from the sandbox's identity, never from a value that the sandbox sends. And the sandbox receives the access token of the customer it serves and no other customer's token.